Zero data retention (ZDR) eligibility extends to thinking titles, the beta Claude Messages API feature that streams short status lines while Claude reasons. The applicable endpoint is `/v1/messages` when the request uses `display: "titles"`. Restrictions apply to Covered Models, so the eligibility is not unconditional. HIPAA is a separate matter, and thinking titles are not eligible for it.